Keeping a complicated collection of integrations running is work that a developer of a Claude application can pass to others. If another party has already implemented the tools for an external service such as GitHub, the application only needs to connect to that party's server, which does the heavy lifting. This shift in who does the work is the key difference made by the Model Context Protocol (MCP) and its MCP servers.